**Matching a server symptom to its Inference hooks test result**

If an AI security server replies with a body that isn't a valid verdict, the Inference hooks **Test connection** control in Claude Enterprise reports "Unparseable response". If the reply carries any status besides 200, the report is "Non-200 status". A server that returns no verdict before the timeout expires produces "Timeout". When the address itself fails a structural check, the fix is an `https://` URL on port 443, and the label is "URL rejected".